A wipe of the default data folder (`~/.claude-science/`, or `%USERPROFILE%\.claude-science\` on Windows) in the now-closed Claude Science desktop app signs the member out. It deletes their environments and any work stored in that folder, including work created before another data directory was set. On Windows and Linux there is a further effect: custom connectors' sign-ins and the keys and tokens saved under **Settings > Credentials** become unreadable, wherever the data directory is located.